**`cli_path` and the bundled Claude Code**

`cli_path` is a field in the options of the Python Claude Agent SDK that lets an application use a separately installed build of Claude Code. It became the way to opt for such a build in version 0.1.8, which began including Claude Code in the SDK package by default. That change removed the requirement to install Claude Code separately.